**Q: Some of our customers' traffic includes PHI and the rest doesn't. Can one EFS organization carry all of it?**

It can't. An organization that processes protected health information (PHI) doesn't get Enterprise Frontier Safeguards (EFS) on Claude Platform. The confirmation also restricts you in the other direction: once you confirm in the Verification Portal that an organization doesn't process PHI, HIPAA readiness is ruled out for that organization, and the choice is among those that are hard or impossible to reverse. With mixed traffic like yours, work out how to split off the traffic containing PHI first, and accept the EFS terms only after that plan exists.